The Claude Code champion kit treats skepticism about Claude Code as healthy and expected, since engineers should be cautious about new tools. Its advice for responding has three steps: acknowledge the concern, offer a brief reframe, and propose one concrete demonstration on the person's own code. Arguing the general case is rarely the most effective response. According to the kit, a single successful experience resolves most concerns.